A Kubernetes Service or an internal load balancer gives the pod of Claude Code's self-hosted Agent Proxy a fixed address. Self-hosted runners connect to that address, and it stays the same when Kubernetes replaces the pod. The example uses a `ClusterIP` Service on port 8443 for runners in the same cluster, while runners outside the cluster need an internal load balancer instead. The pod must have no public address.